"Why did my ETL pipeline fail last night?" and "Trace the upstream lineage of the orders table" are plain-language requests, as are "Create a new DAG that ingests data from S3 into Snowflake every hour", "Set up a dbt project with Cosmos in my Airflow environment" and "Help me migrate this DAG from Airflow 2 to 3". Each appears as an example prompt for Data Engineering, a Claude marketplace plugin that users operate by posing questions and issuing commands of this kind.